A copywriter whose agency claimed its domain under Claude Enterprise doesn't want her old chats in the company workspace, yet she wants an archive. She has begun pasting conversations into a document by hand.

"Start fresh" offers two easier routes. Before choosing it, she can sign in to her personal account, open Settings > Privacy, export her data, and download the file. After choosing it, she can pick "Download your data," and Anthropic emails a link once the account closes. That link expires after 24 hours and may work only once, so she should download right away. Claude for Teachers and FERPA-covered accounts don't get this link.

Neither copy includes the files in her artifacts or the original files she uploaded. The export is for personal records only and can't be imported into the organization's workspace.